The summarization call behind Claude API on-demand compaction (beta header `compact-2026-09-04`) reads the entire conversation you send, and that includes thinking from earlier turns. Supplying your own prompt through `instructions` doesn't alter this: the summarizer's input is the whole conversation whether that string is present or not. The call also receives no exemption from safeguards, which apply to it just as they do to any other request.